Setup for Claude's post-earnings model update workflow has three parts. First, attach the portfolio folder containing the financial model in Claude Cowork. Second, enable the S&P Global connector, which Cowork uses to pull the earnings release and call transcript. Third, have the Claude for Excel and PowerPoint add-in installed, since the cell edits and slide builds take place there. The attached folder might hold a valuation model and the prior deck for the PM meeting.